# `"drop_block"` has no memory

`"drop_block"` is the value of `thinking.block_binding.prefix_mismatch_behavior` that makes the Claude API discard invalid thinking blocks instead of returning the 400 "The block is bound to a different conversation." It affects only the request that carries it, because the API stores nothing about the setting between requests. Every later request in an affected conversation needs it, along with the beta header `anthropic-beta: thinking-binding-controls-2026-08-01`. For saved conversations on preserved-thinking models such as `claude-sonnet-5-6`, store the setting alongside the history, since fixing your code leaves the old change in what was saved.